Each night Sofia's script exports an inventory of everything a Model Context Protocol (MCP) server offers through `resources/list`. It stitches together pages fetched at different times, and lately the report shows one item twice while another is missing.

This is expected behavior under MCP proposal SEP-2549 (created 2026-04-09, Final). A paginated list result, one that includes `nextCursor`, is cached page by page, and there is no cross-page consistency guarantee. If the underlying data changes between page fetches, clients may observe duplicates or gaps, the same trade-off that applies to paginated HTTP APIs. Clients that require a consistent snapshot of the full list SHOULD re-fetch from the beginning, without a cursor. Sofia changes the export to bypass its cached pages and start with a cursor-free `resources/list` request. Since SEP-2549 is preserved as a historical record, she checks the current MCP specification for the authoritative text.